Nadia added `interleaved-thinking-2025-05-14` to the requests of her library-catalog cleanup agent, expecting it to pause and reason after each record lookup. The traces look identical to last week's: one round of reasoning at the beginning, then lookups with no thought between them. Her agent runs on Claude Opus 4.6 (`claude-opus-4-6`) through the Claude API.

The model explains it. Claude Opus 4.6 supports extended thinking, the deprecated setting where `thinking.type` is `enabled` and `budget_tokens` fixes the thinking budget. However, Claude Opus 4.6 ignores the interleaved thinking beta, which is what enables thinking after tool results under extended thinking on the models where it works. For this model the answer is adaptive thinking, selected like this:

```json
{
  "thinking": {"type": "adaptive"}
}
```

Under adaptive thinking, `output_config.effort` is the setting for controlling thinking behavior, in place of `budget_tokens`.